**Beta status of skill scanning configuration in Claude Desktop**

Anyone checking whether Claude Desktop's skill scanning setting is still in Beta can date the change to 2026-12-01. Version v18.19841.1 removed the Beta marking on that day, and no new default came with the removal. The managed configuration key in question, which carried the Beta label until that release, is `skillScanningEnabled`.